A data engineer is reviewing fifteen changed files in the pane that Claude Code's `/diff` command opens, and wants to move around quickly without losing her place. The header, the file list and its toggles stay fixed. The mouse wheel moves the hunks, the blocks of changed lines under them, three rows a tick. Because her list is longer than its eight rows, holding the wheel over the list scrolls it one file a tick instead.

To jump, she clicks a file's row, which puts that file's hunks at the top. From the keyboard, `ctrl+up`/`ctrl+down` and `opt+up`/`opt+down` scroll the list. Pressing `ctrl+x b` moves the comparison base on to the next one, which changes what the working tree is compared against. The built-in `diff` mod supplies all of this.